An agent version in Claude Managed Agents is a fixed state of the agent object: the object is immutable per version. An update that changes the agent, for example by giving it a different system prompt, creates a new version. In the Ruby SDK's beta namespace, `client.beta.agents.update` performs the update, and `version` on the returned object reports the new version.